A technical writer, Oluwaseun, wants a two-second shell step that condenses a project's README whenever he starts on a new repository. He doesn't want to open a chat, and he doesn't want the step to wait for him to approve reading a file.

Claude Code handles this as a one-off task:

```bash
claude --bare -p "Summarize README.md" --allowedTools "Read"
```

The `-p` flag runs Claude Code non-interactively with the prompt. The `--bare` flag turns on bare mode, which reduces startup time by skipping auto-discovery of hooks, skills, MCP servers and similar configuration. The `--allowedTools "Read"` option pre-approves the Read tool, so the call completes without a permission prompt.

Before running it, Oluwaseun must set `ANTHROPIC_API_KEY`, because bare mode doesn't use his subscription login.